A help desk technician at a university gets several tickets quoting the same startup notice from Claude Code: `no setting in the server response could be applied as written`.

The message concerns server-managed settings, the organization policy that Anthropic's servers deliver on Teams and Enterprise plans. Claude Code (v2.1.169 or later) applies nothing from a payload and leaves its cache unchanged when all three conditions hold:

1. Every setting in the payload fails validation.
2. None of them falls back to a stricter value.
3. The payload holds a key other than the retention keys `cleanupPeriodDays` and `desktopSessionCleanupPeriodDays`.

The startup notice, `/status`, and `claude doctor` then report the failed load with that cause, and the entry says which policy the session runs on. Clients that enforce fail-closed startup, through `forceRemoteSettingsRefresh`, exit at startup instead. The technician should ask an Owner or Primary Owner to correct the configuration.